Joel Hron, CTO of Thomson Reuters, said of his engineers in July 2026 that "the act of writing lines of code is no longer the job." In his view the skills that matter most now are systems thinking, judgment and taste. Hron sees the pattern spreading past engineering, with AI making people "more T-shaped," meaning able to reach across product, design and finance rather than staying in one lane.